### A verdict and an output, both pointing at one call

Replies to a custom tool call in Claude Managed Agents carry either a decision or tool output, and each names the call it concerns. The identifier comes from the `agent.custom_tool_use` event: its `id`, which looks like `sevt_abc123` and is read as `event.id` in Python. A decision of `"allow"` or `"deny"` travels in `result`, with the identifier under `tool_use_id`; that event's `type` is `user.tool_confirmation`. Output travels in `content`, with the identifier under `custom_tool_use_id`; that event's `type` is `user.custom_tool_result`.